**I'm putting together a holiday promo and I'm a bit nervous, honestly. A colleague told me the campaign skill in Email Template Design – Automations.app isn't supposed to make up discounts or "ends tonight!" lines. Is that right?**

Your colleague has it right. The skill is called `campaign-html-template`, and the plugin's listing in the Claude marketplace says that it creates its templates "without fabricating offers, dates or urgency." A made-up discount would be a fabricated offer, and an invented "ends tonight!" would be a fabricated date and fabricated urgency. The skill produces responsive email templates for five kinds of campaign: announcement, launch, promotion, seasonal and holiday. A holiday promotion like yours is within that range.